A university research computing group keeps all of its code on an internal Git server. Daniel, the systems administrator, would like the group's Claude Code sessions to stay off GitHub, and he plans to treat it like any other site he has shut out.

His sessions run behind a self-hosted Agent Proxy, where the usual method has two parts. Runners, the machines that host sessions, stay under the runner egress rule. The host is then blocked at the proxy, either with a request hook or by making sure that no Claude Tag bundle and no directly added connector or domain allows it, even through a wildcard.

GitHub is a special case. The proxy relays GitHub traffic, and blocking GitHub's hosts at the proxy has limits. Daniel should check those limits before he relies on the block or tells the group that sessions can't reach GitHub.